Lucía has the ZIP file for the single-cell-rna-qc skill ready, hoping to have Claude check the quality of her single-cell RNA-seq data. In Claude.ai, though, she can't find anywhere to put it. The skills area and its Add option are nowhere to be seen.

When an individual Claude user doesn't see skills or Add, the setting to check is code execution. Lucía searches Settings for "Code execution" and makes sure it is on. After that she can return to the normal route: open skills in Claude, select Add, choose the upload option and select the skill zip file.

Her friend Omar has the same symptom at his company, which uses Claude on a Team plan. His next step is different. On a Team or Enterprise plan, a user who doesn't see skills or Add should contact their team admin.